A community theater's production agent keeps a file of costume measurements and prop locations across rehearsals. The volunteer developer is moving tool execution to a machine backstage and asks how that file will get there.

The file lives in a Claude Managed Agents memory store, attached to sessions as a `memory_store` resource. In a `cloud` environment, Anthropic mounts it at `/mnt/memory/<name>/` as a live FUSE mount.

A `self_hosted` environment delivers it differently. The `EnvironmentWorker` from the Python, TypeScript or Go SDK downloads each store to `/mnt/memory/<store-name>/` and syncs it on an interval, so the directory is a working copy rather than a live mount. The `ant` CLI worker doesn't mount stores, and this support isn't in the C#, Java, PHP, Ruby or Rust SDKs. Self-hosted sessions can't use memory stores on Claude Platform on AWS or on Claude Models on Google Cloud (Anthropic managed).